# Long-running work in Claude Desktop: four changes from August 2026

Much of what Claude Desktop does takes a while: a Research run ends in a report, a Code session can reach a usage limit, and a Cowork task may act in a browser. Three releases in mid-August 2026 adjusted how a person steers such work.

**Research.** Version 1.32885.1 (2026-08-18) introduced message queueing. A message sent while a Research run was still in progress was held in a queue and then sent when the report was ready, so a follow-up could be typed early.

**Code sessions and the usage limit.** Auto-continue lets a Code session pick up again after the 5-hour usage limit. Version 1.32352.0 (2026-08-17) switched it on by default, so sessions left open resumed when the limit reset. To opt out, a user unchecks "Auto-continue when limits reset" in the limit banner, which turns the behavior off for the account.

**Going back in a cloud session.** Version 1.30096.1 (2026-08-13) added Rewind to cloud Code sessions. It could be reached in three ways: the message menu, pressing Esc Esc, or the `/rewind` command. The release also fixed a bug in which rewound-away messages reappeared when a rewound cloud or Remote Control session was reopened.

**Browser permissions in Cowork.** Claude in Chrome asks for access through permission cards. Version 1.32352.0 removed the "Allow all browser actions" option from those cards, leaving users to allow each website instead. The removal affected only the cards, and the switch in Settings was unchanged.